**Two architecture questions for Claude Haiku 5.5. Can our eval job replay production transcripts under its own account? And should our router trim history when it switches models?**

Avoid both.

For the eval job, replay each stored Claude Haiku 5.5 conversation through the account that produced it. If production and evaluation run under different accounts, send the replay through the production account, since that is where the conversation and its thinking blocks came from.

For the router, keep sending the conversation's whole history whenever it moves from one model to another. That holds for deliberate routing and for fallbacks. Be aware that some model switches drop the conversation's reasoning, so check the particular switches your router makes when you migrate to Claude Haiku 5.5.